A dropdown in an internal admin panel at a used-book marketplace is one entry short. The panel fetches the organization's spaces from Claude Platform, and the built-in one where the oldest integration runs never shows up.

The missing entry is the default workspace, the one every Claude Platform organization has. List Workspaces omits it unless the request passes this parameter:

```
include_default=true
```

With the parameter set, the default workspace comes back among the others. The panel needs no special identifier format for it, since it has an ordinary ID with the `wrkspc_` prefix. Workspace IDs look like `wrkspc_01JwQvzr7rXLA5AGx3HKfFUJ`. If the panel later needs details for that entry alone, Get Workspace accepts the default workspace's ID just as it does any other.